Which dependency does a Go project need before it can create environments, agents and sessions in Claude Managed Agents? Those calls live under `client.Beta` in the Anthropic Go SDK, which is fetched with `go get github.com/anthropics/anthropic-sdk-go/v2`. Types and the client constructor come from package `anthropic`, imported as `github.com/anthropics/anthropic-sdk-go/v2`. Client options such as `option.WithAPIKey` come from a second import, `github.com/anthropics/anthropic-sdk-go/v2/option`.

```go
import "github.com/anthropics/anthropic-sdk-go/v2"

client := anthropic.NewClient()
```